Claude Platform OAuth is offered as a Beta Service. That label means it is prerelease software, provided under the developer's agreement with Anthropic, such as the Commercial Terms of Service, together with the Service Specific Terms. While the beta lasts, its endpoints, its request parameters and its behavior can all change. Anthropic also cautions that the service might not be suitable for production use.